**We turn off local Code sessions through the admin console. Could a user restart Claude Desktop and start a local session before the console settings load?**

Not if the previous download already turned them off. On a device that has moved from a managed profile to an Enterprise Admin Console organization, local Code sessions remain off at launch, while the app waits for the console's configuration, whenever the last download had disabled them.

The key involved is `disableDesktopLocalSessions`. After the move, the console's value applies together with the value in Claude Code's managed settings on the device. The value in your old profile, registry policy, or bootstrap server stops counting, even if the console leaves the key unset, so set it in the console if you rely on it.